A civil-engineering consultancy wants an agent that reads thousands of pages of inspection reports, then writes and revises analysis scripts over many steps. Its home-made approach slices the reports into small pieces and stitches short answers together.

Claude Opus 5.5, model ID `claude-opus-5-5`, launched on September 22, 2026 as a model for long-running agentic coding and knowledge work, which describes both halves of this job. Its launch specifications were:

- a 1M token context window
- 128k max output tokens
- adaptive thinking that is always on

The consultancy also had a choice of where to call it. At launch, Claude Opus 5.5 was available on the Claude API, Claude in Amazon Bedrock, Claude Platform on AWS, Claude Models on Google Cloud (Google managed), and Claude in Microsoft Foundry.